Failures in a Qase test run can be real product bugs or they can be automation, environment and flaky noise. The Quality Supervisor plugin in the Claude marketplace sorts them by grouping the failures according to error signature, setting the product bugs apart from the noise and filing defects. Its listing assigns this work to `triaging-test-failures`.